The morning after a release, support agents at a software company report that the ticket-triage plugin's new build has a broken command. The developer's first idea is to dig up the old files and upload them again.

A re-upload isn't needed with the Claude Enterprise Plugins API, because every upload creates an immutable version, and `served_version_id` points to the one members are served. To roll back an organization-owned plugin, list its history with `GET /v1/organizations/plugins/{plugin_id}/versions`, then send `POST /v1/organizations/plugins/{plugin_id}` setting `served_version_id` to the earlier version. Rolling forward to a fixed build works the same way, with the newer version.

Choosing a version pins the plugin permanently, so later API uploads are not served until chosen. While content scanning is on, the chosen version's `content_scan` determines whether the request is allowed.